**Operations briefing: running a fleet of Zoom meeting bots**

This briefing summarizes what the meeting-bots guide in the partner-built Zoom plugin for Claude (anthropics/knowledge-work-plugins repository) recommends for running bots, the headless applications that join Zoom meetings as participants, at scale.

*Platform.* The Meeting SDK for Linux is the guide's recommended base. Zoom's modern headless sample lives at github.com/zoom/meetingsdk-headless-linux-sample, and its traditional raw recording sample at github.com/zoom/meetingsdk-linux-raw-recording-sample. Teams that need invisible bots are pointed to Real-time Media Streams (RTMS) instead.

*Capacity.* One bot instance serves one meeting, which the guide attributes to an SDK limitation. The suggested container deployment is Kubernetes with 1 pod per bot, each given 2-4 GB RAM and 1-2 CPU cores. By those figures, ten simultaneous meetings call for ten pods, 20-40 GB RAM and 10-20 cores.

*Assignment and health.* A message queue such as Redis or RabbitMQ handles bot assignments, and heartbeat checks monitor the health of bot instances.

*Dropped sessions.* Each bot handles unexpected disconnection in its meeting status callback:

```cpp
void onMeetingStatusChanged(MeetingStatus status, int iResult) {
    if (status == MEETING_STATUS_ENDED || status == MEETING_STATUS_FAILED) {
        cleanup();
        // Optionally reconnect
        if (shouldReconnect) {
            scheduleReconnect();
        }
    }
}
```

Both an ended meeting and a failed one trigger `cleanup()`. A reconnect is optional and is scheduled only when `shouldReconnect` is true.